`client.Beta.Messages.*` is the beta client path in the official Anthropic C# SDK for the Claude API, and it takes types from `Anthropic.Models.Beta.Messages`. The advisor tool, context editing and task budgets go through it. These features stay on the non-beta `client.Messages.*` path and its types: user profiles, Agent Skills, cache diagnostics, the memory tool, programmatic tool calling, tool search, web search, vision, citations, search results, mid-conversation system messages, and request and response headers. Both message namespaces define a class named `MessageCreateParams`, so the version passed in has to match the client path being called.